After investigating the messages that Anthropic asked about, a team enrolled in Enterprise Frontier Safeguards (beta) has to report two things: that it looked into the Safety Case, and what it found. If the team has no integration with the Safety Cases API, it does this by placing a JSON document in its Case bucket. A mistake in that document triggers no alert from Anthropic, which makes checking it against the rules for a valid file the team's own job. This document is called the response file.